**Forum answer: "My server is broken and I think it's the database"**

*Question:* I'm running self-hosted Claude Managed Agents with Docker Compose for development. Something is wrong, and I suspect PostgreSQL. How do I confirm that?

*Answer:* Start by asking whether the server is up at all, because the database can be involved at two different stages.

If the server never comes up, look at the `migrate` container. It runs once, creates the database tables, and has to exit with status `0` before the server starts:

```bash
docker compose logs migrate
```

If the server is up, its readiness check tells you more. An answer of `not_ready` contains a check whose state is `failed`. When that check is `database`, one of two things happened: the database rejected the server's login, for example because of a wrong password, or an open connection broke. The server log separates them:

```bash
docker compose logs -f cma-server
```

Should the log show neither, check that the server can reach the database.

Other answers point elsewhere. A failed `upstream` check is about your Claude API key being rejected. An answer that stays `degraded` can mean that the server is calling itself instead of the Claude API, and if that isn't the cause, the same `cma-server` log shows what failed.

One more thing to rule out: open your release archive and look for a `compose` directory. An archive that lacks it is an earlier release, and the Compose quickstart commands don't match it. Your Anthropic account team can supply the current release. Use the self-hosted upgrade procedure to move a deployment that's already running.